When Claude stops asking about a connector tool that you wanted to approve each time, check whether you chose "Always allow" for the tool or its group. That choice overrides "Always ask," even when made inside a chat or from your phone. The "Always ask" control sits on the tool's row under Tool permissions, which you reach on the web or in Claude Desktop by opening Customize > Connectors, picking the connector and selecting its Permissions tab. It is reaching Pro, Max, Ultra, Team and Enterprise plans gradually, and organization settings take precedence on the last two.